A mergers adviser named Tunde is preparing to sell a family-owned manufacturer. Before he adopts any new data tool, he wants to know how much of the market it covers, because a thin database would miss likely acquirers and comparable past sales.

For the Grasp connector, the figures come from Grasp's own listing in the Claude marketplace. It gives three counts: 100m+ companies, 500k+ buyers and 500k+ deals. The listing says that Grasp brings "the most exhaustive private-market database" into Claude and that the data comes straight from the source. The buyer count speaks to Tunde's search for acquirers, and the deal count to his search for earlier transactions. Both the numbers and the superlative are Grasp's description of its own product, so Tunde records them in his notes as the vendor's claims.